Kenji manages a team that writes firmware and the web services behind it. He is deciding whether a new scanner is worth evaluating and asks what kinds of bugs it actually goes after.

Anthropic's Claude Security, whose scans run on Claude Mythos 5.1, focuses on high-severity vulnerabilities. The categories that Anthropic names include memory corruption, injection flaws, authentication bypasses, and complex logic errors that pattern-matching tools typically miss. Pattern-matching tools are scanners that compare code against rules for known vulnerability patterns.

Anthropic also says where it considers the product strongest: Claude Security is "particularly effective" at finding context-dependent vulnerabilities, the ones that require understanding code across multiple files. Kenji can compare that list with his own concerns, such as memory bugs in the firmware or a login check that can be bypassed in the services.